Anthropic's guide "Claude for the legal industry" characterizes the work legal teams tend to bring to Claude first: it is document-heavy, follows a standard shape, and gets human review before it ships. Claude takes on the drafting so that reviewers can focus on work requiring judgment, like client counseling and final contract review. The guide describes its lists of use cases for in-house teams and legal practices as illustrative rather than exhaustive.